A new technical writer, Dana, opens a pull request that fixes a broken code sample. Soon a comment appears from an account she has never seen in the team list, `claude[bot]`, saying that it will chase down CI failures and work through review comments. She wonders whose account this is.

The comment comes from PR Steward, an agent that works on the GitHub pull requests you open in repositories where it's turned on. On github.com, PR Steward posts its comments as `claude[bot]`, which is the account of the Claude GitHub App at https://github.com/apps/claude. Its first comment is headed **Claude PR Steward**, and later progress comments come from the same account. Its commits are identified differently: they show `Claude <noreply@anthropic.com>` as author and committer.